An organization with usage from more than 100 Slack channels cannot count on seeing all of them when it breaks token usage out by `slack_channel_id` in the legacy Claude Enterprise usage report. Only the top 100 groups of a time bucket get rows, and the rest are left out with no remainder row standing in for them. The same limit applies to any dimension with over 100 distinct values, because it is the per-bucket group cap of the `group_by[]` parameter on `GET /v1/organizations/analytics/usage_report`.